**User identity on Claude for M365 spans**

User identity on the OpenTelemetry spans from Claude for M365 (Claude for Excel, PowerPoint, Word, and Outlook) depends on how people sign in. Where users have neither a Claude account sign-in nor a Claude for Government sign-in, the spans delivered to the custom collector do not name the user. A session can still be isolated by `session.id`, but linking it to a person requires matching a span's `request_id` against gateway or cloud provider logs that record that ID and identify each user.